Customer interactions across multiple channels, handled by AI-assisted agents and digital workers running on Claude, are the subject of a Claude customer case study about a CX provider with more than 35 years in the field. The provider reaches Claude through Amazon Bedrock. It is called Humach, a name that combines "humans + machines," and CX here is short for customer experience.